**A client canceled their contract, so we want to cut their Linked billing link from our side. What are the options?**

You have two deliberate ways to end a connection in Linked billing, the Claude Platform OAuth beta feature that bills your app's requests to a customer's Claude organization. Your back end can end it through the API, in which case Anthropic emails the customer's Admin and Billing members. Alternatively, an Admin of your organization can unlink the customer in the Claude Console, and no email goes out. Whichever you choose, tell the client yourself that you unlinked them. Anthropic doesn't guarantee that an email is sent or delivered, even on the API route.